**Using other credentials for a fallback credit retry**

When the credentials on a retry belong to a different organization than those on the refused request, the Claude API won't accept the refusal's credit token. That token is part of the fallback credit beta (`fallback-credit-2026-07-01`), which saves a second caching charge when a refused request goes to another model. Reusing the refused request's credentials for the retry clears the failure. It shows up as status 400, type `invalid_request_error`, with the text below, except on Amazon Bedrock and Claude Models on Google Cloud (Google managed), where the ending is `this account`.

```text
fallback_credit_token: does not belong to this organization
```